**Activating an MCP channel from the SDK**

Channel activation for MCP (Model Context Protocol) servers can be driven from code that uses the Claude Agent SDK for TypeScript. Support for this came in release 0.2.84 and consisted of two parts. The `McpServerStatus` type, which describes a server's status, gained a `capabilities` field, and the SDK gained a method called `enableChannel()`.